The finance lead at a startup running a voice product has watched model bills climb, and the engineers are also worried about response delays. She asks whether another voice company has brought down both at once. According to Anthropic's case study on Hume AI, prompt caching with Claude did that for Hume, which builds the EVI voice-to-voice platform. The case study reports that prompt caching helped Hume reduce costs by 80% and decrease latency, the delay before a response arrives, by 10% or more. Its headline summary states the same results as an 80% reduction in costs and a 10% decrease in latency. These are Hume's reported results from its own platform, so she presents them to her team as one company's outcome.